An application that adds the same geography setting to every Claude API call can start failing when it targets an earlier model. Requests to models that precede Claude 4.6 are rejected with a 400 error if they specify where inference should run. Without that field, these models are charged standard prices. The field is `inference_geo`, and support for it begins with Claude 4.6 models such as Claude Opus 4.6 and Claude Sonnet 4.6.